A resource link, with the `type` value `resource_link`, points a prompt message at additional context or data without embedding the contents of the resource. In the Model Context Protocol (MCP), version 2026-07-28, messages in a server's prompt template MAY include such links. The message returns a URI, and the client can fetch it:

```json
{
  "type": "resource_link",
  "uri": "file:///project/src/main.rs",
  "name": "main.rs",
  "description": "Primary application entry point",
  "mimeType": "text/x-rust"
}
```